Public channels are included when access is granted to Claude across a Slack workspace, just as private ones are. Granting the same access in one channel, such as a support channel, lets Claude use it in that channel. The difference matters because members of a channel can put that access to work by way of Claude, which makes private channels the only suitable place for anything sensitive. In Claude Tag, the access is a Bundle (for example, one named Support tools), and the attachment is a Bundle target, created with the Claude Tag API (beta, limited to Claude Enterprise organizations).